**Q: We're building a chat window on the Claude API in Java. A teammate says the Java SDK can only hand back complete responses, so showing text progressively would mean writing raw HTTP code. Is that right?**

No, the Anthropic Java SDK has streaming methods built in. For messages, call `client.messages().createStreaming(params)`, where `params` is the same kind of `MessageCreateParams` object you'd use for a regular request. The response comes back as a stream of chunks, and your code can process each chunk the moment it arrives, without waiting for the full response.

```java
MessageCreateParams params = MessageCreateParams.builder()
    .maxTokens(1024L)
    .addUserMessage("Hello, Claude")
    .model(Model.CLAUDE_OPUS_5_6)
    .build();

try (StreamResponse<RawMessageStreamEvent> streamResponse = client.messages().createStreaming(params)) {
    streamResponse.stream().forEach(chunk -> System.out.println(chunk));
}
```

That example uses the synchronous client. Asynchronous clients stream too, through the same `createStreaming` method name.